The Ordinal connector for Claude can triage LinkedIn comments and @mentions, and it can reply or react from connected accounts. One condition applies: LinkedIn comment and mention monitoring is available only on Ordinal workspaces where it is enabled. The connector's tools include `ordinal_list_linkedin_monitoring_comments`, `ordinal_list_linkedin_monitoring_mentions`, `ordinal_list_linkedin_monitoring_posts` and `ordinal_get_linkedin_mention`. Ordinal is a LinkedIn-first social media platform for B2B teams.